The Flipsnack connector for Claude lets a user control who can read a private flipbook collection in their Flipsnack account. A private collection has a list of allowed readers, and the connector can either view that list or replace it. Replacing a collection's reader permissions is marked as destructive, which means that Claude asks before it carries out the replacement.